**Comparison: three growth-pulse checks that point at one weak spot**

Several default thresholds in the growth-pulse skill, part of Anthropic's small-business plugin, ask whether a single channel, product or funnel stage dominates the picture. The skill's thresholds file grades each one green, yellow or red.

| Check | Green | Yellow | Red |
|---|---|---|---|
| Channel concentration (one channel's share of revenue) | no channel above 60% | one channel at 60% to 80% | one channel above 80% |
| Product concentration (top product's share of revenue) | under 30% | 30% to 50% | above 50% |
| Stage drop-off (share of entrants that one funnel stage loses) | no stage loses more than 50% | one stage loses 50% to 70% | one stage loses more than 70% |

The product bands are tighter than the channel bands. A top product turns red above 50% of revenue, a share at which a single channel can still be green.

Each red carries a different meaning. For channels, red is a fragility flag, and it applies even when the trend is up. For products, the skill tells Claude to name the product, because the whole trend is really that one item. For funnel stages, the file calls a red result almost always the highest-value finding in the pulse, the report that the skill produces.

Product performance also has two rules that involve no color. Claude is told always to name the top 3 and bottom 3 products by revenue, and to flag any product whose revenue moved more than 25%, whether up or down.